At a small charity, the fundraising staff type one request into Claude's Chat, copy whatever comes back into a donor letter, and close the window. Their director wants to know which single habit to teach first.

The habit is iterating, which means refining the response through follow-up turns. Anthropic's AI Fluency Index identifies it as Chat's signature move, the gateway behavior that most reliably lifts other fluency skills. Users who iterate show stronger fluency on every other dimension the Index measures. Users who send one message and leave show almost no critical evaluation at all.

In practice, the director can have each person take a first draft and send follow-ups, such as asking for a warmer opening or a shorter second paragraph. Iteration creates the space where other skills develop, and a Chat curriculum that doesn't establish it early will struggle to build anything on top.